**My main agent runs `claude-opus-5-5` with house style rules in its system prompt. Workers that a workflow makes up inherit both, right?**

Only the model carries over. Claude Managed Agents (beta) calls an agent defined by the workflow an inline agent, and calls the agent that the session runs the session agent. An inline agent uses the session agent's model, so in your setup it runs on `claude-opus-5-5`. Its system prompt is a different text: the one that the workflow wrote for it. The session agent's prompt, with your style rules, isn't the one the inline agent has.

The workflow also supplies the inline agent's name and description. When the workflow provides no name, the server assigns one.